The `webhook-timestamp` header on a Claude Managed Agents (beta) webhook records when a delivery attempt was signed. Every retry gets a new value, which keeps retries from being rejected by the SDK's freshness check, the test that refuses payloads more than 5 minutes old. The header says nothing about when the event happened. For that, read the payload's `created_at` (`createdAt` in Java and PHP, `CreatedAt` in C# and Go).